An Enterprise admin wanted to stop all outside messages from being pushed into Claude Code sessions, so she emptied the list of approved plugins. A week later a developer mentioned he was still pushing test events into his session from a homemade server.

These pushed events come from Claude Code channels, MCP servers that deliver messages into a running session (research preview). Her managed settings looked like this:

```json
{
  "channelsEnabled": true,
  "allowedChannelPlugins": []
}
```

An empty `allowedChannelPlugins` array blocks every channel plugin from the allowlist, but the `--dangerously-load-development-channels` flag can still bypass that block for local testing. To block the development flag too for Team, Enterprise, and Console sign-ins, she should leave `channelsEnabled` unset instead. The empty array suits an organization that wants no approved plugins while still letting developers test channels they build.